**Looking for built-in help with grouped messages**

Sofia is a freelance developer building a support inbox for a bicycle shop. She has her own code for keeping related messages together, and before investing more time in it she wants to evaluate what her Claude library offers in that area. The project uses version 1.0.0 of the Anthropic Foundry SDK for TypeScript.

The feature to evaluate is message threads. Version 1.1.0 of the Anthropic TypeScript Foundry SDK, released on 2026-10-22, added API support for message threads. It came out one day after 1.0.0, so her install just misses it, and she needs to upgrade to at least 1.1.0.

A project still on a 0.x version has one more thing to handle along the way: 1.0.0, released on 2026-10-21, added support for API version `2026-10-21`, and that was flagged as a breaking change.